**What does "chunking" decide in Claude's citations feature?**

*Newbie question. I keep seeing that documents are "chunked" when citations are on. Does that set a limit on how long a citation can be?*

It sets the floor. Chunking is the step where the Claude API divides a document's contents into pieces, and those pieces define the minimum granularity of a citation: the smallest unit Claude can point to.

Take a plain text or PDF document, which the API chunks into sentences. Claude can cite one sentence when that is enough to support a claim. It can also chain several consecutive sentences together to cite a paragraph or a longer passage. For custom content documents, your own content blocks are the chunks, since the API does not split them further.